Fast mode is supported by Claude Fable 5.2 and Claude Mythos 5.2 in Messages API requests. Claude Managed Agents is handled differently: if an agent's `model` object sets `speed: "fast"`, that setting should be removed when the agent moves to one of these models. Priority Tier is a separate matter, and it supports neither Claude Fable 5.2 nor Claude Mythos 5.2.